Claude Chat, the conversational way of working with Claude, is the better pick over Claude Cowork in three situations. The first is a one-off question. The second is wanting a thought partner while working through a problem. The third is a task that is light on context, with no spread of files or sources to draw from. Cowork, the mode for delegating whole jobs, is aimed at clear deliverables that touch files or tools.